**Questions and answers on connector calls in Anthropic's small-business plugin**

*Why is `payment_status: UNPAID` not enough in Airwallex?*
The plugin's notes say that a `VOIDED` invoice still reports `UNPAID`, so `list_billing_invoices` also needs `status: FINALIZED`. Date filters (`from_created_at`, `to_created_at`) use the `+0000` offset, because a trailing `Z` is rejected on the invoice list.

*Where are the customer name and the ledger invoice number?*
Airwallex rows hold only `billing_customer_id`, and `retrieve_billing_customer` returns the name and email. The ledger number, when present, is in `metadata`; `number` is Airwallex's own.

*How does Claude change a Salesforce record?*
The owner adds the Headless 360 server as a custom connector with a per-org address. Claude is to `discover` ranked operations from a plain-words goal, `describe` the chosen one, and `dispatch` it only for a write that the owner approved. `dispatch` enforces the signed-in user's access. Counts, SOQL queries and searches go through `dispatch_readonly`, an undescribed operation is never dispatched, and no delete exists.

*What do Mailchimp, Shopify and Square require?*
Mailchimp's `get_capabilities` takes `user_request` (the owner's goal in words) plus a `category` from its enum, and the reply is shown verbatim. Shopify's `get-inventory-levels` reads one `productId` per call with no bulk option. Square's `get_service_info` and `get_type_info` fail without a `service` string such as `refunds` or `customers`, after which `make_api_request` targets that service.

*Where does a newly found fix go?*
A call that fails on shape and works on retry gets a row in `shared/connector-call-shapes.md`, not in one skill, so all skills using that connector receive it together. Behaviour traps go in per-connector files such as `gmail-inbox-traps.md` or `quickbooks-report-traps.md`.